**Gem in the Claude Marketplace: An Overview**

Gem appears in the Claude marketplace on claude.com as a plugin for recruiting data. Its listing carries the one-line description "Access, analyze, and manage your Gem data in Claude" and invites users to connect Gem with Claude so that recruiting data is available where they work.

The connection is called the Gem MCP. According to the listing, it supports four kinds of work, all in natural language: querying hiring analytics, pulling applications, rediscovering past talent, and taking bulk actions.

The listing names 24 tools, the individual operations that the Gem MCP offers in Claude. Judging by their names, they reach eleven kinds of object: people, applications, jobs, openings, tasks, projects, sequences, metrics, saved reports, dashboards and widgets.

Six of the 24 deal with recruiting records:

- `get_application`
- `get_job`
- `get_opening`
- `get_person`
- `get_tasks`
- `add_note_to_person`

Five names in this group begin with `get_`, one each for applications, jobs, openings, people and tasks. The sixth, `add_note_to_person`, is the only tool in the whole list that begins with `add_`. People are therefore the one kind of record in this group with two tools to their name: `get_person` and `add_note_to_person`. Jobs and openings are handled by separate tools, `get_job` and `get_opening`. The other 18 tools in the Gem MCP belong to projects, sequences, and analytics and reporting.